**Is `RunToCompletion()` the only way to drive a tool conversation with Claude in Go?**

*It's the one call I copied from a sample, and I assumed the runner was all or nothing.*

It is one of three. The beta tool runner in the Claude API's Go SDK (`BetaToolRunner`), which handles the tool use loop for you, offers these:

- `RunToCompletion()` suits simple one-shot usage. It runs until Claude produces a final response and returns that message.
- `All()` is an iterator for processing each message in the conversation.
- `NextMessage()` gives step-by-step iteration, one message at a time.

The one-shot form looks like this:

```go
message, err := runner.RunToCompletion(context.Background())
```

Keep that call for a script that needs only the final answer. Switch to `All()` or `NextMessage()` when the messages along the way matter.